**Breaking a user's consumption down by token type**

A single total does not show whether a user's tokens were uncached input, cache reads, cache creation or output. Each row of the Claude API's legacy per-user report separates them into `uncached_input_tokens`, `cache_read_input_tokens`, `cache_creation` and `output_tokens`, with `total_tokens` covering all types.

```json
"cache_read_input_tokens": 3200000,
"output_tokens": 891000,
"total_tokens": 5377000,
"uncached_input_tokens": 1284500
```

These sample values come from Get Per-User Token Usage (`/v1/organizations/analytics/user_usage_report`), which Claude Enterprise organizations call with a `read:analytics` key.